Version `2.24.0` of the `ant` CLI is the latest version of Anthropic's command-line tool for the Claude API. Its package is published through the releases of `github.com/anthropics/anthropic-cli` on GitHub. For shell scripting, the tool supplies typed flags and response transforms. A script that uses `ant` calls the Claude API directly, sending each request and handling each response itself.